The `beta` property of the client in the Anthropic TypeScript SDK (`@anthropic-ai/sdk`) is the entry point for most beta features of the Claude API. Beta features are capabilities offered ahead of general release so that new functionality can be tested and early feedback gathered. Calling through `client.beta` is one half of the setup. The other half is naming the feature: its beta header value goes in the `betas` array of the message request, as shown here for context editing.

```typescript
const client = new Anthropic();
const response = await client.beta.messages.create({
  model: "claude-opus-5-6",
  max_tokens: 1024,
  messages: [{ role: "user", content: "Hello, Claude" }],
  betas: ["context-management-2025-06-27"]
});
```